A research lab publishes its Claude Code plugins in a GitHub repository, and graduate student Emeka wants to get them without leaving VS Code. He also has a stale catalog from a previous lab to clear out.

The Claude Code VS Code extension manages these catalogs, called marketplaces, in its plugins dialog. Emeka types `/plugins` in the prompt box and opens the **Marketplaces** tab. To add the lab's marketplace, he enters its GitHub repository; a URL or a local path is accepted too. When the lab publishes more plugins, the refresh icon updates that marketplace's plugin list.

The trash icon removes the old marketplace. Before he confirms, he should check the installed plugins that the prompt names, because removing the marketplace can uninstall them.